The SDK retry count option controls how many times an Anthropic SDK automatically retries a `429` error from Claude fast mode, with a default of up to two. Its spelling follows each language:

| Language | Setting |
| --- | --- |
| Python | `max_retries` |
| TypeScript, PHP | `maxRetries` |
| Java | `.maxRetries()` |
| C# | `MaxRetries` |
| Go | `option.WithMaxRetries()` |
| Rust | `.max_retries()` |

Setting it to `0` skips the automatic retries, and it also disables retries for other transient errors such as overloaded and internal server errors.